A university lab coordinator picked six Slack channels for Claude to join while finishing setup. The page then showed "Couldn't add Claude to some channels. Add Claude from Slack instead." In Slack she finds Claude in four of the channels, and missing from #equipment and #grant-drafts.

This message belongs to the **Launch Claude Tag** step of Claude Tag setup. It means Claude Tag is on, but Claude didn't join every channel that was selected. The remaining work happens in Slack, one channel at a time.

She opens each channel that Claude is missing from and runs:

```
/invite @Claude
```

For her that means running the command once in #equipment and once in #grant-drafts. The four channels that Claude already joined need nothing further.